Chrome 80, Edge 80, Firefox 75 and Safari 14 are the minimum browser versions that the Zoom plugin's `video-sdk/web` skill for Claude gives for custom Zoom video sessions in the browser. A supported browser is not enough alone: the developer also needs an SDK Key and Secret from the Zoom Marketplace, plus a JWT token signature produced on the server side. Together these make up the stated system requirements of the Zoom Video SDK for Web.